**Fast mode on Claude Models on Google Cloud (Anthropic managed): models and versions**

Claude Models on Google Cloud (Anthropic managed) is a provider on which Claude Code supports fast mode, the configuration that lowers latency for a higher cost per token. The eligible models are Opus 5.5 and later, plus Fable 5.2. Claude Code v2.1.352 or later is required, and Opus 5.6 raises that minimum to v2.1.354. The Code tab of Claude Desktop doesn't offer fast mode on this provider.